**Which Expo plugin skills involve a paid service**

The treasurer of a volunteer cycling club approves any spending on the club's app. A member who maintains the app wants to add a plugin to Claude that helps with releases and updates, and the treasurer asks whether any part of it relies on something that costs money.

The answer appears in the listing of the Expo plugin in the Claude marketplace on claude.com. Under "What's included" it shows these skills:

- eas-app-stores
- eas-hosting
- eas-observe
- eas-simulator
- eas-update
- eas-update-insights

The description of every one of the six begins with the label "EAS service (paid)". So store deployment, hosting, EAS Observe, remote simulators, over-the-air updates and update health checks, as these skills handle them, each go through an EAS service that the listing marks as paid. The treasurer can use the six names as the list of items to discuss with the maintainer.